**Q: What do I need set up before I write any code for a Zoom App?**

The zoom-apps-sdk skill in the Zoom plugin for Claude names six prerequisites. You need an app configured as the "Zoom App" type in the Zoom Marketplace, along with OAuth credentials (Client ID and Secret) that have Zoom Apps scopes. You also need a web application, for which the skill recommends Node.js with Express, and your domain has to be on the Marketplace domain allowlist. Local development calls for ngrok or an HTTPS tunnel, and the backend server needs Node.js 18+. The skill warns that when the domain is not allowlisted, the Zoom client shows a blank panel with no error message.